A garden-planning assistant built on Claude is about to launch. With no traffic to sample, the developer needs dozens of test questions and has decided to generate them. She wants them to be as awkward as real ones.

The `/claude-api build-eval` workflow has a recipe for synthesizing inputs for an eval, the set of examples that an app is run against and graded on. First, collect three to five real examples written by the developer. Second, get a sentence on what makes a case hard in this domain. Hers might be: "Questions are hard when the gardener's goals conflict with the plot's shade and soil." Third, synthesize variations of those examples.

Inventing cases from the system prompt alone is what the recipe avoids, because synthesis with nothing real to anchor on yields simplistic evals. Even when anchored, synthesized inputs remain the lowest-fidelity source.